Someone who runs email marketing in Poptin and wants to handle that work through Claude can find a plugin for it in the Claude marketplace on claude.com. The listed tasks cover writing campaign drafts, analyzing campaigns, and sending test emails. They also cover five actions on a campaign: sending, scheduling, pausing, resuming, and deleting. The plugin that offers these functions is named Email Campaigns & Newsletters - Poptin.